The `phases` list of a dynamic workflow run in Claude Managed Agents (beta) holds the phases that the workflow declares, and it may be empty. Today it includes every phase of the run, and they execute one at a time, in list order, each at most once. The API makes no promise of that. Pair each `workflow_run.phase_ended` with its start through `phase_started_id` instead of position. Also tolerate several phases open together, a started phase absent from the list, and listed phases that never start and send no event, even when the run completes.